All the adjusters at an insurance brokerage work on Windows laptops. Their systems administrator has only seen a shell-script example for passing the Box secret to Claude Desktop on third-party inference, and she needs the Windows equivalent.

On Windows, the client secret helper script, which supplies the Box OAuth client's secret to Claude Desktop, is a `.cmd` file. She can save it as, for example, `C:\Program Files\Corp\box-mcp-secret.cmd`:

```bat
@echo off
echo {"clientSecret":"YOUR_BOX_CLIENT_SECRET"}
```

That JSON object must be the only output on stdout. Because the secret sits in the file, whoever can read the file can see it. Where the laptops have a secret store or vault CLI, she should have the script read the secret from that instead. Device management delivers the file to a folder that only administrators can change.